# Two teams, one rollback: how fingerprint records change an MCP tunnel leak check

Consider two organizations on Claude Enterprise. Each started replacing the certificate authority (CA) for its MCP tunnel, then went back to the old CA. Each has a running proxy on an added host that might still serve a certificate from the new CA. Now a token leaks at both, and each engineer must list the CAs that should be on the tunnel so that an Owner can compare the list with **Certificates**.

**Team A wrote down the new CA's fingerprint.** After a return to the old CA, the new CA's fingerprint joins the list whenever a proxy, including one on an added host, might still serve a certificate from it. The engineer adds it, and the Owner can match that certificate during the comparison.

**Team B has no record.** A CA without a recorded fingerprint, old or new, accounts for one certificate only when three conditions are all true:

1. A case for adding another CA applies, and a return to the old CA qualifies.
2. A running proxy might still serve that CA.
3. No record of its fingerprint exists.

Team B meets all three. Its Owner revokes no certificate on the tunnel, contacts the Anthropic account team and still checks the tokens. Had no running proxy been able to serve that CA, the second condition would fail and the allowance wouldn't apply.

**What a wrong revoke costs either team.** As soon as a CA is revoked, requests fail on any install that still uses it. Service returns when an Owner adds the CA again or the engineer replaces it, and adding it again is ruled out if its key could be exposed.